Japanese companies have long grown alongside trusted local partners, and a reseller arrangement lets those partners deliver Claude in the customer's own language and currency, using contracts already in place. That was the case made for the Claude Partner Network reseller program by Anthropic's Executive Officer and Head of Japan, Hidetoshi Tojo, who also spoke of helping more organizations in Japan put Claude to work safely.